`max_content_bytes`, the per-span limit on content in an Anthropic telemetry destination's `traces` settings, depends on `content_mode`. According to the reference for the Anthropic Terraform provider's `anthropic_beta_telemetry_destinations` data source, a destination whose `content_mode` is `metadata_only` keeps its `max_content_bytes` value. The limit applies once `content_mode` is `content`. The `content_mode` attribute describes what exported spans contain, and these two values are the ones available.